**We're a .NET shop. How do I set up a C# client for Claude on Amazon Bedrock?**

Import `Anthropic.Bedrock` and build an `AnthropicBedrockClient` from the credentials that `AnthropicBedrockCredentialsHelper.FromEnv()` returns. That call is awaited, and the `?? throw` handles the case where no credentials come back. Then send the request with `Messages.Create`. This example targets Claude Opus 4.6 on `bedrock-runtime`:

```csharp
using Anthropic.Bedrock;
using Anthropic.Models.Messages;

AnthropicBedrockClient client = new(
    await AnthropicBedrockCredentialsHelper.FromEnv()
    ?? throw new InvalidOperationException("AWS credentials not configured.")
);

var response = await client.Messages.Create(new MessageCreateParams
{
    Model = "global.anthropic.claude-opus-4-6-v1",
    MaxTokens = 256,
    Messages = [new() { Role = Role.User, Content = "Hello, world" }],
});
```

Models numbered 4.6 or lower don't support API version `2026-10-21` on Bedrock. The latest SDK sends it by default, so pin the last major version before that change.